**`mcp_toolset` as the `definition` of a system-message tool (beta)**

`mcp_toolset` can serve as the `definition` inside a `tool_definition`, which a system message's `tool_addition` block carries in the Claude Messages API. From that position onward, the named MCP server's tools are on offer. The object is identical to the one used in `tools`, so `default_config` and `configs` apply here as well.

```json
{
  "role": "system",
  "content": [
    {
      "type": "tool_addition",
      "tool": {
        "type": "tool_definition",
        "definition": { "type": "mcp_toolset", "mcp_server_name": "calendar" }
      }
    }
  ]
}
```